Among the pre-closing actions that `diligence-issue-extraction` passes to the `closing-checklist` skill is a category for regulatory filings and approvals. The skill, which belongs to the corporate-legal plugin in Anthropic's claude-for-legal repository, lists HSR, CFIUS, foreign-investment review and sector-specific approvals flagged during extraction as examples. Each such finding becomes a checklist item rather than staying only in the diligence memo.